A recipe app sends Claude eight blocks of cooking guidance and marks only the eighth for reuse. Its developer later ships a lighter feature that sends just the first four blocks, expects them to be stored already, and finds no reuse on the first call.

Claude prompt caching writes at breakpoints and nowhere else. A breakpoint is a block marked with `cache_control`, and each one produces exactly one cache entry: a hash of the prefix (everything from the prompt's start) ending at that block. Marking block 8 created an entry for blocks 1 through 8 as a whole. Positions 1 through 7 received no entries of their own, so nothing matches a prefix that stops at block 4.

To share the shorter prefix, put `cache_control` on block 4 as well as block 8 in the full request. Each marked block then gets its own entry, within the limit of 4 breakpoints per request.